A data engineer in her second week at a logistics company has half-finished changes on a branch. She has two questions: will an automated review find problems in this work, and how does the company usually write this kind of code?

The Greptile plugin for Claude Code addresses both. Greptile is an AI code review agent for GitHub and GitLab, and its plugin is listed on the claude.com marketplace. With it, a Claude Code user can run Greptile code reviews on their working branch, meaning the branch they are currently developing on. The same plugin can search the organization's knowledge base and coding patterns, which is where her second question gets its answer. After setting up a Greptile API key, she starts the review with a prompt such as "trigger a new code review on my current branch".